Rosa stopped a setup interview halfway to get to a clinic shift. Back at her desk two days later, she wants to know whether she must answer everything again.

That depends on the state of one file. The cold-start-interview skill of the law-student plugin, in Anthropic's claude-for-legal repository, first reads `~/.claude/plugins/config/claude-for-legal/law-student/CLAUDE.md` and handles four cases:

- If the file does not exist, it starts the interview.
- If it contains `<!-- SETUP PAUSED AT: -->`, it greets the student and offers to resume from that section.
- If it contains `[PLACEHOLDER]` markers but no pause comment, the template was never completed, so it offers to start fresh or resume where the placeholders begin.
- If it is populated, with no placeholders and no pause comment, it skips unless `--redo` is given.

When Rosa runs `/law-student:cold-start-interview` again and the pause comment is there, she is offered her old place.